Foreign net buying and selling (net buy/sell asing), the top gainers and losers, top accumulation, momentum and sector rotation are all things a user may want to ask Claude about for the Indonesia Stock Exchange. Data on each of these reaches Claude through Invezgo, a connector in the Claude marketplace that links Claude to Indonesian stock market data.